**Can an agent session be capped in euros?**

No: a Claude Managed Agents (beta) spend cap supports `USD` alone, entered as an uppercase ISO-4217 code. The kind of budget is fixed too, with `"limit"` as the constant value of `type`. The currency sits inside the cap field of the `budget` object, which a C# or Go developer finds as `MaxListCost` and a Java or PHP developer as `maxListCost`. Both are SDK spellings of `max_list_cost`.